**Status report: what Emergent had in place, planned and under study**

Emergent builds autonomous coding agents with Claude. This report sorts its work by status at the time of Anthropic's customer case study, which does not identify a Claude model version.

**In place.** Claude debugged autonomously on Emergent's platform. It analyzed stack traces (the records of function calls leading to an error), identified root causes and implemented fixes with no human intervention. For visual testing, it used vision capabilities to verify user interface (UI) functionality. Claude also made architecture decisions, such as selecting appropriate tech stacks and implementing design patterns.

**Near term.** Emergent was developing mobile and desktop application capabilities.

**Medium term.** Voice coding was one project. With it, users would describe applications verbally while Emergent built them in real time. Screen sharing was another, intended to let users point at problems for the agent to fix.

**Joint work with Anthropic.** Emergent was collaborating with Anthropic on production performance benchmarking, multi-agent orchestration patterns, long-context optimization and real-world reliability metrics. Multi-agent orchestration refers to dividing a project among Claude instances with specialized tasks. The case study describes benefits in both directions: Emergent's testing and evaluation data helped Anthropic understand production applications, and model improvements directly enhanced the platform's capabilities.

CEO and co-founder Mukund Jha stated the common aim this way: "Our shared goal is making software development accessible to anyone who can describe what they need, regardless of technical background."